**Which generated file metadata values can be null**

Code that reads metadata for a file the assistant made through tool use has to allow for missing values. In the Claude Compliance API response from `GET /v1/compliance/apps/chats/generated-files/{claude_gen_file_id}`, five of the seven fields may be null: the chat (`claude_chat_id`), the creation time (`created_at`), the hash (`md5`), the MIME type (`mime_type`) and the size (`size_bytes`). The file's identifier and its display name always arrive as strings, in `id` and `filename`.